Three developers at a weather-data company have just joined a call because the public feed stopped updating. Tomás, the newest of them, asks what should happen first, since everyone is already poking at logs and nobody is in charge.

The incident-response skill in Anthropic's Engineering plugin sets out four phases in order: Triage, Communicate, Mitigate and Postmortem. The team is in Phase 1, Triage, which has three tasks.

First, severity is assessed on a scale from SEV1 to SEV4, where SEV1 means the service is down for all users and SEV4 is a cosmetic or low-impact issue. Second, the affected systems and users are identified. Third, roles are assigned, which the skill lists as IC, comms and responders.

For Tomás's team, that means settling how serious the outage is, who it reaches and who does what before the Communicate phase begins.